**Q: Our scheduled agent runs on self-hosted Claude Managed Agents often start late at peak hours, and a frequent schedule seems to collapse several runs into one. Bug?**

That is the expected behavior when every server is busy. A scheduled run waits up to 30 minutes so that people's messages go first, and then it starts. If the same schedule comes due several times during that wait, it runs once, which accounts for the collapsed runs.

When busy servers delay runs often, you have two remedies: add a server, or raise `scheduler.max_concurrent_turns`. To see which runs were skipped, search the server's log for `skipped a deployment's scheduled runs`.